A bakery owner is talking with Claude about a spring menu and wants to see it laid out visually without leaving the conversation for another website. That move is no longer needed. On December 14, 2026, Anthropic announced in the Claude changelog that Claude Design is now built into Claude. According to the announcement, a user can go from an idea to a design in the same Claude conversation. Anthropic gave this as its reason for closing the separate site at claude.ai/design on that date. The baker can stay in the chat where the menu idea took shape and start the design there, and the new design opens on a full canvas.